Priya maintains a Go service that uploads contracts and manages reusable instruction packs for Claude. After a dependency upgrade, her Go client returned differently shaped responses than a shell script that calls the same endpoints over raw HTTP.

The difference came from version 1.68.0 (2026-08-27) of the Anthropic Go SDK (anthropic-sdk-go). In that release the beta Files and Skills services, `client.Beta.Files` and `client.Beta.Skills`, stopped sending the `files-api-2025-04-14` and `skills-2025-10-02` headers. They began returning the same shapes as the generally available `client.Files` and `client.Skills`, with type names that carry a `Beta` prefix.

Her shell script still sent the dated headers, and requests that send them over raw HTTP keep receiving the beta shapes. Priya can update her Go code to the new shapes and treat the script as a separate caller that gets the older format while it sends those headers.